**Q: I manage a sales team. I figured the manager report in the Common Room plugin gives me a leaderboard of my reps. Does it?**

It doesn't. The README for the Common Room plugin says that the `manager-report` skill never scores or ranks reps. What it provides is a team snapshot with team totals and activity counts for each rep, 1:1 prep with coaching flags, a view of which plays the team worked, and trends. Any list that appears in the report can be turned into a segment.

You reach the skill by asking Claude in plain language, with phrases such as "How's my team doing", "prep me for a 1:1 with [rep]" or "which plays did my team work".